Keeping an existing email marketing setup is compatible with the Claude marketplace plugin called Email List Growth - Automations.app. A user does not have to switch tools to use its 16 skills for growing an email list. The plugin's listing names Poptin as something a user may try, and it describes that choice as optional.